**Per-store directories under `/mnt/memory/`**

Per-store directories, such as `/mnt/memory/user-preferences/`, hold the working copy of one memory store for a self-hosted Claude Managed Agents session. They belong to `EnvironmentWorker`, the Python, TypeScript or Go SDK worker, which creates each one when a session starts and removes it when the session ends. Do not create them by hand. If something already exists at a store's path, the worker refuses the work item.